An infrastructure agent has a toggle that lets it look at servers without changing them. Flipping the toggle replaces the tool list with a smaller one and swaps in a stricter system prompt. Midway through a conversation on Claude Mythos 5.2, the flip invalidates the reasoning built up so far.

Claude Mythos 5.2 has preserved thinking on the Claude API: each `thinking` block's `signature` records the `system` prompt, the set of `tools` and the earlier messages. Swapping the tool list or system prompt in place to enter a mode such as plan or read-only is an edit, and replayed blocks stop matching.

The fix is to express the mode change by appending. The agent withdraws tools with `tool_removal` and offers them again later with `tool_addition`. The mode's instructions arrive as an appended message, and the system prompt stays as it was at the start of the conversation.